Starting points differ on a city bike-share team. One developer has only a rough idea for a station-rebalancing agent, a second has a link to a page that describes an agent, and a third wants a ready-made research template.

A single command for Claude Managed Agents, Anthropic's hosted agent product, serves all three, depending on what follows it:

```
/claude-api managed-agents-onboard
/claude-api managed-agents-onboard https://...
/claude-api managed-agents-onboard deep-researcher
```

With no argument, the command runs the onboarding interview, which opens by asking what the agent should do and what kicks it off. With a URL, the page at that address replaces the interview. With a quickstart name such as `deep-researcher`, onboarding proceeds from that template.

The first developer doesn't miss out on templates by taking the interview: once the job is described, a template that fits is offered one time before the flow continues.